Amara builds a mail-alert MCP server for many customers and wants the proxy in front of it to send each customer's subscription traffic to the right backend. Today the proxy digs the customer out of the JSON body. The MCP Events extension (SEP-3415, created 2026-10-05, status Final) offers a cleaner route.

Each event type has an `inputSchema` describing its subscription arguments. A server MAY mark properties there with `x-mcp-header`, the annotation that the Streamable HTTP transport defines for tool parameters. Clients then copy those arguments into headers, and intermediaries can route and apply policy on values such as a region or a tenant without parsing the body.

Amara annotates her tenant argument but leaves the sender-address filter unmarked. Header values are visible to network intermediaries, so servers SHOULD NOT annotate arguments that may hold sensitive data.